Data engineer Mei-Ling keeps her team's reusable Claude Code procedures in a separate folder, `../team-tools`, and copies them by hand into every pipeline repository. The copies keep drifting apart.

Claude Code can load them where they are through an additional directory. She starts Claude Code with `--add-dir ../team-tools`, or runs this at the prompt:

```text
/add-dir ../team-tools
```

Either way, Claude Code loads the skills (folders with a `SKILL.md` of instructions) in that directory's `.claude/skills/`, together with its `.claude/commands/` and `.claude/agents/`.

If nothing shows up, there are a few conditions to check. These loads depend on the `project` setting source, which is on by default. A `strictPluginOnlyCustomization` policy, bare mode, and `--safe-mode` each restrict them further.